Claude Managed Agents hosted Anthropic's Terminal-Bench 3 evaluation, a public benchmark for terminal agents, on August 27 to 28, 2026. The runs departed from the platform's setup in one respect: its built-in tools were swapped for two custom tools, a shell and a file editor. The evaluation harness ran both inside each task's own container. Every other platform setting stayed at the default for external accounts. Each model was run twice, at `high` effort.